**`anthropic-version` header on Get RBAC Role**

`anthropic-version` is an optional string header accepted by Get RBAC Role, the Claude API endpoint at `GET /v1/organizations/rbac_roles/{rbac_role_id}` that retrieves a role-based access control (RBAC) Role. The endpoint is open to Claude Enterprise organizations only. The example request for it sets the header to `2026-10-21`:

```bash
curl https://api.anthropic.com/v1/organizations/rbac_roles/$RBAC_ROLE_ID \
    -H 'anthropic-version: 2026-10-21' \
    -H "Authorization: Bearer $ANTHROPIC_API_KEY"
```